**The transcripts prove my change does what I said it would, and cost is level with our current Claude setup. It's harmless, so why not keep it?**

Under the adoption gates of an eval-driven cost-reduction search, that result is a rejection: an edit that didn't bite. You passed the mechanism gate, which checks that the predicted effect appears in the measurements, but that is one of three gates and all three are required. The cost-margin gate asks for a configuration that is strictly cheaper than the incumbent, beyond a margin registered before round 1 and measured on the stated pricing basis. A tie does not meet that bar. The search exists to reduce cost at equal-or-better quality, so the incumbent keeps its place.